**Picking a model for an assistant that mixes tool calls and chat**

A travel assistant on the Claude API thinks, calls a flight lookup tool, answers, and then receives typed replies from its user. Its developer wants past reasoning to remain in context and in the prompt cache's stored prefix after each typed reply. That calls for a model that preserves thinking blocks by default when non-tool-result user content arrives. The qualifying models are every Claude Mythos and Claude Fable model, Claude Haiku 5.5, Claude Sonnet 4.6 plus later Sonnet models, and Claude Opus 4.5 plus later Opus models.